Two testers convert the same contract PDF on different machines and compare results. One of them wants to know whether the same tool did the work in both cases.

The answer is in the output of doc-extract, the document-to-text skill in Anthropic's Claude for Healthcare plugin. Its JSON includes a `method` field, which names the extractor that actually produced the text:

```json
{ "text": "...", "method": "liteparse | pdftotext | rtf-to-text | passthrough", "pages": 12 }
```

The value is one of four: `liteparse`, `pdftotext`, `rtf-to-text` or `passthrough`. For a PDF the field is informative because two routes exist. Liteparse handles PDFs after the skill's `bun install` setup, and `pdftotext` serves as the fallback when poppler is installed. If one tester sees `liteparse` and the other sees `pdftotext`, their text came from different extractors.